**Code review: a version map for the Anthropic PHP SDK's client features**

A pull request adds a lookup table to our own application. Each key is our label for a feature, and each value is the Anthropic PHP SDK release that introduced it.

```php
$introducedIn = [
    'vertex_eu_region'    => '0.14.0',
    'upload_methods'      => '0.15.0',
    'workload_identity'   => '0.18.0',
    'claude_platform_aws' => '0.21.0',
    'request_middleware'  => '0.30.0',
];
```

**Comment 1.** All five values are correct. The Vertex EU region was added on 2026-04-10, upload methods were enabled on 2026-04-14, and the AWS client for Claude Platform on AWS shipped on 2026-05-11.

**Comment 2, on `workload_identity`.** Workload Identity Federation did arrive in 0.18.0 (2026-05-04). Our service also targets a workspace during OIDC federation token exchange, and that ability came a day later in 0.19.0 (2026-05-05). Please give it a separate entry.

**Comment 3.** Version 0.18.0 contained more than federation. It added interactive OAuth, auth profiles, MCP tool helpers and support for setting headers through environment variables. Add rows for the ones we use.

**Comment 4, on `request_middleware`.** The 0.30.0 value (2026-06-18) covers request middleware itself. Our logging middleware wants the attempt's `RequestOptions`, and the optional passing of that object began in 0.35.0 (2026-07-01).

**Comment 5.** The table has nothing for Bedrock Mantle. That client was created in 0.11.0 (2026-04-07) and changed to use an auth header in 0.15.0.

Requested additions:

```php
$introducedIn['oidc_workspace_target']      = '0.19.0';
$introducedIn['middleware_request_options'] = '0.35.0';
$introducedIn['mantle_auth_header']         = '0.15.0';
```